The comma-joined header value is the replacement, on `anthropic` Python SDK 1.x, for writing one header name in two casings to get two lines. Since 1.x matches names case-insensitively, the later spelling overwrites the earlier one and the first value is lost.

```python
# Before: relied on both lines being sent
extra_headers={"X-Tag": "alpha", "x-tag": "beta"}

# After
extra_headers={"X-Tag": "alpha,beta"}
```

The edit is needed only where the code actually depended on both lines arriving.